Mateo has two Ruby jobs. One logs Claude's streamed responses, and he wants it to see every event, even kinds his installed gem has never heard of. The other exports analytics reports, where he guesses at whether more pages remain and how fresh the numbers are.

Version 1.81.0 of the Anthropic Ruby SDK, released on 2026-10-20, addressed both jobs. It made the client yield server-sent events with unrecognized event names, so those events reach his streaming code. His handler should therefore include a fallback branch for event names it does not expect.

The same release added `data_refreshed_at` and `has_more` to analytics report pages. On 1.81.0 or later, Mateo's export can keep requesting pages while `has_more` indicates that more remain, and it can stamp each export with `data_refreshed_at` to show when the data was refreshed.